**Passing `@`-mentioned paths instead of expanding them**

Claude Code normally expands files and directories that you mention with `@`. An alternative exists from v2.1.299: Claude is handed only the paths, plus a note telling it to read them with its file tools. You get this behavior by setting the environment variable `CLAUDE_CODE_DISABLE_FILE_MENTIONS` to `1`. A value placed in project settings or local settings has no effect.

```powershell
$env:CLAUDE_CODE_DISABLE_FILE_MENTIONS = "1"
claude
```